A data engineer at a regional logistics firm spends most of her day in Claude Code, and her company's data lives in Oracle AI Data Platform (AIDP) Workbench. She would like to describe what she needs done to that data in ordinary sentences, without leaving her coding assistant.

The Oracle AI Data Platform Workbench Engineer Agent is a plugin that fits this need. Oracle makes it, it is listed in the Claude plugin marketplace, and it is built for Claude Code. The listing describes it as a 37-skill agent that operates the full Spark/Delta lakehouse of AIDP Workbench in natural language.

Those 37 skills span catalog discovery, Spark SQL generation, file ingestion, pipelines, clusters, debugging and platform governance. She finds the plugin on its marketplace page, which also links to the plugin's source, and adds it to Claude Code.